Gating Bash calls by hand is unnecessary for participants in Anthropic's StockPilot workshop, because their inventory agent runs those calls inside an isolated per-session container. The workshop's README treats that Claude Managed Agents sandbox as the production-grade boundary. Some readers may want the local-Bash equivalent of the F1 pattern, where F1 is the daily low-stock sweep eval task. They are directed to Programmatic Tool Calling.